**Q: Does `/legal-clinic:customize` check for settings that contradict each other?**

It is written to. The customize skill in Anthropic's legal-clinic plugin tells Claude to flag the tension when a requested change would make the clinic profile internally inconsistent. It gives two examples. One is a formal review queue turned on alongside an informal supervision note. The other is a practice area turned on with no jurisdiction rules configured.

A separate guardrail limits the scope of the conversation: "One change at a time. Don't re-ask the whole interview." The interview meant there is the plugin's cold-start setup, which customize exists to spare you from repeating.